Inspecting a slide deck visually requires one image per slide. Getting there takes four steps in sequence: convert the `.pptx` to a PDF, delete old slide images, render the PDF pages as JPEGs, and list the resulting files.

```bash
python scripts/office/soffice.py --headless --convert-to pdf output.pptx
rm -f slide-*.jpg
pdftoppm -jpeg -r 150 output.pdf slide
ls -1 "$PWD"/slide-*.jpg
```

This is the sequence that Anthropic's pptx skill gives Claude under the heading "Converting to Images". The skill lives at `skills/pptx/SKILL.md` in the anthropics/skills repository on GitHub.